The `anthropic` and `aws-sdk-core` gems together give Ruby code access to Claude Platform on AWS, which Anthropic operates through AWS infrastructure:

```
gem install anthropic aws-sdk-core
```

The client accepts the region and workspace ID as keyword arguments:

```ruby
Anthropic::AWSClient.new(aws_region: "...", workspace_id: "...")
```

It can also be created as plain `Anthropic::AWSClient.new` when `AWS_REGION` and `ANTHROPIC_AWS_WORKSPACE_ID` are in the environment. Spell `AWS` in capitals; writing `AwsClient` raises a `NameError`.